An operations lead for a ski-resort concierge app is extending a colleague's IAM role. The role can already sign in and add the company's encryption key, and the last job is connecting that key to a workspace. She wonders whether one more Anthropic action is enough.

It isn't. Attaching a customer-managed encryption key (CMEK) on Claude Platform on AWS takes permissions of two kinds on the IAM principal:

- One workspace action: `aws-external-anthropic:UpdateWorkspace` or `aws-external-anthropic:CreateWorkspace`.
- Three AWS KMS actions on the key itself: `kms:DescribeKey`, `kms:Encrypt`, and `kms:Decrypt`.

Her colleague also asked to choose the key from a list. That convenience is optional and needs `kms:ListKeys` together with `kms:DescribeKey`. If the lead wants the smallest role that can attach the key, she can leave `kms:ListKeys` out, but `kms:DescribeKey` stays, since attaching requires it anyway.